**Development setup for the QuickDesign CLI**

The QuickDesign CLI's code is at `https://github.com/ottasilver/quickdesign-cli`. Development starts by cloning it, installing dependencies, building, and running `npm link`, which makes `quickdesign` available on PATH. Two environment variables then point the CLI at a local BFF (QuickDesign's API backend): a base URL and a local Supabase JWT as the token.

```bash
git clone https://github.com/ottasilver/quickdesign-cli
cd quickdesign-cli
npm install
npm run build
npm link

export QUICKDESIGN_BASE_URL=http://localhost:3001
export QUICKDESIGN_TOKEN="<your local supabase jwt>"
```